Claude for Teachers, when running a scheduled coaching routine such as "Every Day at Four", gets the day's lesson from the teacher's TeachFX recording. It reads the lesson from that recording and then reports back to the teacher on two points: what worked, and what to adjust. In that example routine, this happens every school day at four.